**Troubleshooting: a Ruby port prints the whole conversation**

**Situation.** A developer rewrites a small Claude script in Ruby. Earlier versions in other languages printed only the closing answer from the tool runner, the beta SDK helper that runs Claude's tool calls in a loop. The Ruby version prints content from every turn.

```ruby
runner = client.beta.messages.tool_runner(
  model: Anthropic::Model::CLAUDE_OPUS_5_6,
  max_tokens: 1024,
  tools: [GetWeather.new, CalculateSum.new],
  messages: [{role: "user", content: "What's 15 + 27?"}]
)

all_messages = runner.run_until_finished
all_messages.each { |msg| puts msg.content }
```

**Cause.** The Ruby SDK is behaving as designed. `run_until_finished` hands back all of the messages, while the comparable calls in four other SDKs give a single final message:

- In Python, `final_message = runner.until_done()` works on a runner from `client.beta.messages.tool_runner(...)`, and text comes from blocks where `block.type == "text"`.
- In TypeScript, no method is called at all. `const finalMessage = await runner;` awaits the object returned by `client.beta.messages.toolRunner({...})`.
- In C#, the line is `var finalMessage = await runner.RunUntilDoneAsync();`, and `block.TryPickText(out var textBlock)` extracts the text. The runner comes from `client.Beta.Messages.ToolRunner`, whose second argument lists the tools.
- In PHP, `$finalMessage = $runner->runUntilDone();` follows a call to `$client->beta->messages->toolRunner(...)`.

**Fix.** Treat the Ruby return value as a collection. Code that wants only Claude's closing answer should read the last entry of `all_messages` and print that message's content, and code that wants every turn can keep the `each` loop shown above.